**The life cycle of a federation issuer and rule under Terraform**

Two Workload Identity Federation objects are followed here from creation to teardown with Anthropic's Terraform provider on the Claude API. The issuer represents an identity provider that signs workload tokens. The rule maps matching tokens to a service account.

*Creation.* A rule's `oauth_scope` accepts just two values through the API: `workspace:developer` and `workspace:inference`. A rule with another scope, `org:admin` for example, is managed in the Claude Console. Limit the rule's reach with `workspace_id`, and reserve `applies_to_all_workspaces` for a rule that must cover each workspace in the organization. The `audience` field belongs only on rules whose workloads mint tokens with a custom audience.

*Operation.* The issuer can be as short as this:

```hcl
resource "anthropic_federation_issuer" "github" {
  name       = "github-actions"
  issuer_url = "https://token.actions.githubusercontent.com"
}
```

No keys appear, since the signing keys are found through OIDC discovery. Avoid writing keys inline in the issuer's `jwks` attribute: such keys rotate only when someone changes the configuration.

*Teardown.* Order matters, because the API can't archive an issuer or a service account as long as a rule that isn't archived refers to it. Terraform removes the rule first when the rule's `issuer_id` and `target.service_account.service_account_id` are set by reference. Inside the `anthropic_federation_rule` block, with a service account resource named `ci`, write:

```hcl
  issuer_id = anthropic_federation_issuer.github.id
  target = {
    service_account = { service_account_id = anthropic_service_account.ci.id }
  }
```

Pasting the IDs as literal strings gives up that ordering.